**Q: Someone told me you must be in the Cyber Verification Program to get Claude Mythos 5.2. We don't do security work, so that's the end of it, right?**

Not necessarily. The Cyber Verification Program is one example of Anthropic's verification programs. The actual rule is broader: Claude Mythos 5.2 is available only to organizations verified through Anthropic's verification programs, plural. To request access, your organization applies to the program that covers its use case, so the question to settle is whether a program fits what you do. Details on the Cyber Verification Program are at https://support.claude.com/articles/14604842. Until your organization is verified through one of the programs, it can't use Claude Mythos 5.2 on any platform.